**Changing who can close a finding on a pull request**

To let a different person close findings by resolving review threads in Claude Approvals, the GitHub check that reports outstanding approvers, you change the policy and merge it. Wait five minutes after that merge. A thread that is still marked resolved has to be reopened and then resolved again by a person on the list. Pushing a fix is the remaining step if the check keeps not passing. The setting you edit in the policy is the `findings` key.